Age thresholds, parental consent, data protection, advertising limits, and enforcement are the five topics that one Claude marketplace plugin names as its scope, and its listing puts the reach at 200+ markets. All five belong to the regulation of children's digital safety. The assistant that answers questions on them comes from k-ID and is named neimo.